**Q: Am I right that even phone scripts and web pages get listed with the consent documents in the NIH/FDA template from the anthropics/healthcare clinical-trial-protocol skill?**

Yes. Section 10.1.1.1, Consent/Assent and Other Informational Documents Provided to Participants, calls for a list of all consent and/or assent documents and materials submitted with the protocol. That list includes consent and/or assent forms, printed or web-based materials, phone scripts and any other related material. Section 10.1.1.1 should also demonstrate that the consent form contains all required regulatory elements. If needed, it describes special documents or materials as well, and the template gives Braille, another language and audio recording as its examples.